"Did anyone touch the nightly job?" asks a developer at a ski-resort ticketing company. Nobody did, yet syncing the project's Claude Managed Agents files stops with a refusal on that deployment.

An outdated CLI is a known cause. Some versions of Anthropic's `ant` CLI older than 2.18.0 read the `async_tools` field in a deployment's response as an edit. `ant apply` then refuses a deployment that nobody edited. Updating to 2.18.0 or later fixes this:

```sh
ant --version
curl -fsSL https://platform.claude.com/install/ant.sh | sh   # Linux, WSL, macOS: run again to upgrade
ant apply
```

A refusal on 2.18.0 or later can have a different reason. From that version, `ant apply` refuses a deployment that was paused or unpaused since its last apply, a case that needs `--force` after checking that nobody made other changes.